For more fluent non-English output from Claude, add a request for "idiomatic speech as if it were a native speaker" to the prompt. For more reliable language selection, write out the input and output languages you want, even though automatic detection of the target language is something Claude can do. Both techniques belong to the practice of giving clear language context, which applies to multilingual content on Claude Platform.